Open Slack before touching your code when a new channel can't be set up and the Claude Tag API answers `404`. Look for a channel that has been archived, one that sits in a different workspace than you expected, or one that is not visible to Claude's Slack app. Confirm too that the app is installed, either in the workspace or, when your organization holds that workspace through an Enterprise Grid, on the Grid itself. These are the checks made first by Set Up Slack Channel in this Claude Enterprise beta.